Some Claude Tag Bundle credentials are read-only, meaning that claude.ai is where they are changed. Sending `DELETE /v1/organizations/claude_tag/bundles/{bundle_id}/credentials/{credential_id}` for such a credential results in an HTTP 400 response. The beta Delete Bundle Credential endpoint of the Claude API labels this case by setting `error.details.error_code` to `credential_read_only`.